Eight search strings locate the Claude credentials used by `limited` cloud sandboxes in Claude Managed Agents (beta). Look for them in the files, repositories, agent prompts and deployments that your sessions use:

- **API keys and Claude Code routine tokens:** `ANTHROPIC_API_KEY`, `sk-ant-`, `claude_code/routines`
- **Claude API access tokens:** `ANTHROPIC_AUTH_TOKEN`, `ANTHROPIC_PROFILE`, `fdrl_`
- **Self-hosted worker credentials:** `ANTHROPIC_ENVIRONMENT_KEY`, `ANTHROPIC_WORK_SECRET`

Vault credentials need a check as well, for API keys from any Claude organization.